The night before a customer-health presentation, Aiko notices that the revenue and satisfaction figures in her files came from exports made a while ago. Her habit is to log into each dashboard, read the number and retype it onto the slide.

Claude in Chrome covers this step when Claude Cowork builds her deck. Aiko names the dashboards in her prompt, for instance Looker for revenue and Delighted for NPS. Through Claude in Chrome, Claude opens those dashboards in new browser tabs and pulls the current live numbers directly from them. Her prompt can be as plain as asking Claude to check the numbers it finds against the Looker dashboard and to grab the latest NPS from Delighted. Claude in Chrome is required whenever the prompt asks for dashboard checks like these.